**Troubleshooting entry: the client-side fallback retry returns a 400 error**

*Applies to:* the client-side fallback middleware in the Claude SDKs (beta), which retries a refused request on fallback models that you list. Each item in that list is called a fallback entry.

*Symptom:* The first model refuses, the middleware retries, and the retry fails with a 400 error.

*Cause:* The retry carries the settings from your original request. A setting that suited the first model may be one that the fallback model does not accept. Fast mode is a frequent culprit, so check whether the request includes `speed: "fast"`.

*Fix:* Read the error to find the field that it names. On the fallback entry, override that field in one of two ways: supply a different value, or set it to `null`, which removes it from the retry.

*Streaming caveat:* An override on an entry does not always take effect. When the request streams, the TypeScript, C#, Java, and Ruby SDKs take just two settings from the entry, `model` and `speed`, and disregard the others. If the field that you need to change is any other one, set its value on the request itself, or turn streaming off for that request.

*Seeing each attempt:* Register another SDK middleware after the fallback middleware and have it log. In that position it sees every request, which includes the retry that drew the 400.